# How the `block-rm` scripts treat unreadable input

The example `block-rm` scripts for Claude Code, `block-rm.sh` in Bash and `block-rm.ps1` in PowerShell, are `PreToolUse` hooks that guard against destructive deletions. Both deny the tool call if they cannot read their input. They print a deny decision with the reason "Hook could not read its input" and exit 0. The Bash version does it like this:

```bash
COMMAND=$(jq -er '.tool_input.command // ""') || {
  echo '{"hookSpecificOutput": {"hookEventName": "PreToolUse", "permissionDecision": "deny", "permissionDecisionReason": "Hook could not read its input"}}'
  exit 0
}
```

A missing command is a different case in Bash: it becomes an empty string, and the script makes no decision.